Halfway through an online debate tournament, the organizer notices that one group has six speakers and another has two. She asks the volunteer who built the tournament's web page for a button that shifts a person from one group to another.

The Zoom Web SDK has a method for this, `ZoomMtg.BreakoutRoom.moveUserToBreakoutRoom`, which moves a participant between breakout rooms, the smaller groups a host splits a meeting into. The Breakout Rooms reference in the Zoom plugin, in Anthropic's knowledge-work-plugins repository, gives this call:

```javascript
ZoomMtg.BreakoutRoom.moveUserToBreakoutRoom({
  targetRoomId: 'destination-room-id',
  userId: 12345678,
  success: (response) => console.log('Moved:', response),
  error: (error) => console.error('Error:', error)
});
```

`targetRoomId` is the ID of the destination room, and `userId` identifies the participant being moved. The example passes no ID for the room the person is leaving. The reference lists a separate method, `assignUserToBreakoutRoom`, for assigning a user to a room.